# Why the append-only fix can break Claude conversations in progress

Preserved thinking on the Claude API ties each `thinking` block to the conversation that preceded it. When the block is sent back, a prefix check verifies that nothing earlier has changed. Developers respond by making the harness append-only, so that it adds to the history and never rewrites it. The refactor carries a hazard of its own: if it alters `system` or `tools`, then from the standpoint of a conversation already under way it is an edit like any other release.

Consider a harness that stops rebuilding `system` on each turn and adopts a fixed prompt. New conversations benefit. A running conversation that suddenly receives the fixed prompt has had its history changed, so it should continue with what it last sent successfully.

The opening message follows the same rule and stays as last sent. One exception is a deliberate decision to move a file or stored memory out of that message or out of `system`. Such a move invalidates all of the conversation's earlier thinking; on 2026-12-16 it was observed on the Claude API to return a 400 with `prefix_mismatch_behavior` in `"error"` mode.

Two kinds of change cannot wait for old conversations to end, and they travel differently:

- **Safety changes are appended.** A withdrawn tool arrives as a `tool_removal` block, and a revised instruction arrives as a system message, in running and new conversations alike.
- **Mandatory deletions are real edits.** A secret, injected text or personal data that must be deleted comes out of `system` and `tools` even mid-conversation, and all of that conversation's thinking blocks are deleted with it. Keeping the thinking is never a reason to keep sending the text.